An admin who wants to check which security controls apply to Claude in Excel, Word, PowerPoint, and Outlook has a place to review them, provided the organization is on Claude Enterprise. That place is the security center. Reviewing the controls for all four of these applications there is a new capability, announced by Anthropic for Claude Enterprise admins.